A security analyst is asked to confirm that a few outside workers did not open files beyond their remit, and he expects to lose his morning to it. Anthropic's security team demonstrated CLUE, its Claude-powered detection and response platform, on this common data governance scenario: checking whether three contractors had accessed any documents they shouldn't have over the past two months. According to Jackie Bow, technical lead of the team that built CLUE, such an investigation would typically take at least half a day of manual work, including querying access logs, cross-referencing permissions and reviewing document classifications. With CLUE, Claude reads the request, formulates a plan and generates verbose queries that abstract the technical complexity. The investigation finishes in minutes and produces a summary and recommendations, with full transparency into every query run.